Lawyers may use email and cloud storage if they take reasonable care in choosing and supervising the vendor, and Anthropic sees generative AI tools such as Claude following the same arc. In its perspective as of June 2026, which is not legal advice, bar authorities have not banned the technology but have held lawyers to duties they already had: competence, confidentiality, supervision, and verification. The opinions it cites are state and local ones from Florida, D.C., New York City, Pennsylvania, Texas, Oregon, and Alaska, among others, all following in time ABA Formal Op. 512 of 2024.